**Declining a non-web URL in a Claude browsing session**

Say your browser automation permits only `http` and `https` addresses, and a `navigate` call from the Claude API's browser use tool asks for some other scheme. Nothing loads, yet the call is still answered:

```json
{
  "type": "tool_result",
  "tool_use_id": "toolu_01LeUTyqkhRxBFq1QTG3pkwN",
  "toolset_name": "browser",
  "is_error": true,
  "content": "Error: Navigation refused. Only http and https URLs are allowed."
}
```

A call to a member tool that is disabled, or that you haven't implemented, is handled the same way, with wording such as `Error: javascript_exec is not enabled in this environment.` Both refusals take the form of an error result flagged `is_error: true`.